Olu maintains a shared repository and once put `CLAUDE_CODE_DISABLE_ATTACHMENTS` into its `.claude/settings.json`, expecting every contributor to inherit it. A teammate reports that on a freshly updated Claude Code the entry has no effect. Olu tries moving it to `.claude/settings.local.json`, with the same result.

Both files stopped counting for this variable in Claude Code 2.1.290 (October 5, 2026). That release changed `CLAUDE_CODE_DISABLE_ATTACHMENTS` so that a repository's `.claude/settings.json` or `.claude/settings.local.json` could no longer set it.

The variable can still be set from three other places: the shell, user settings and managed settings. Each contributor who wants it can define it in their shell or in their own user settings. If Olu needs it applied without relying on individual contributors, managed settings are the place that still accepts it.